**Q: I keep staring at a blank prompt box. Is there a basic template for writing Kling 3 Pro prompts in QuickDesign?**

There is. The QuickDesign skill for the `@quickdesign/cli` tool gives a compact prompt skeleton for Kling 3 Pro:

```
<scene description>. <action / motion verbs OK here, unlike Seedance>.
<aspect ratio> format.
```

It has three parts in order. The prompt opens by describing the scene, then states the action or motion, and ends with the aspect ratio followed by the word "format." The note inside the second slot marks a difference between models: action and motion verbs are fine for Kling 3 Pro, unlike Seedance (the skill's comparison model is Seedance 2.0 R2V). The skill also advises adding `No music score.` and `No subtitles.` to Kling 3 Pro prompts to be safe.